**Q: Product wants replies that get straight to the point, no warm-up sentence. We're on `claude-opus-5-6`, so I can't seed the reply. Options?**

A: Ask in the system prompt, which is the `system` field of the Claude Messages API request, and end `messages` with a `user` message. The same approach covers any output format other than schema-following JSON: describe the format there. In Python:

```python
message = anthropic.Anthropic().messages.create(
    model="claude-opus-5-6",
    max_tokens=1024,
    system="Answer directly, with no introduction. Use a numbered list.",
    messages=[{"role": "user", "content": "How do I repot a fern?"}],
)
```

Expect a weaker promise than before. A prefill, the final `assistant` message that Claude 4.5 and earlier models continue, fixes how the response starts. A system prompt instruction doesn't guarantee the opening, so have your code check the response's text.